Ads by Markifact carries the Verified developer tier in the Claude marketplace. The marketplace explains the label this way: "Verified plugins come from developers whose identity Anthropic has verified." The developer in this case is Markifact. Two categories are attached to the plugin's listing, Marketing and APIs.